**Why does an aquarium agent's log show so few failures?**

In November 2026, a public aquarium's developer runs about twenty Claude API calls from a `limited` cloud sandbox on Claude Managed Agents (beta) and expects most to be refused. Only a handful are.

That matches the schedule. Before December 14, 2026, three kinds of listed call fail, whichever organization owns the key:

| Call | Session's organization | Another organization |
| --- | --- | --- |
| Create or update an `mcp_oauth` vault credential with a `refresh` block | 403 | 403 |
| Validate an `mcp_oauth` vault credential | 400 | 400 or 403 |
| Create, update or delete memory stores or memories, archive a store, redact a memory version | 403 | 403 |

These three need moving out of the sandbox now. The remaining listed errors reach sandboxes in stages from that date, so those calls should be moved as well.